**Decision guide: when and how to use Claude in Chrome**

These choices reflect Claude in Chrome as Anthropic described it at general availability on August 26, 2026.

**If the tool does not connect to Claude,** Claude in Chrome fits. Internal dashboards, legacy systems and vendor portals are typical cases. Claude uses the logins you already have, and it can see your current page, follow links, move between pages, read and type text, and complete forms.

**If the task involves files on your computer or other applications,** use the Claude desktop app, which was still required for that work.

**If you use another Chromium browser or a mobile device,** Claude in Chrome did not yet run there. It installs from the Chrome Web Store.

**If you administer an Enterprise plan,** you can manage Claude in Chrome in Organization Settings and limit it to approved domains.

**If you are choosing between automatic and manual approval,** consider what each involves. Claude automatically approves actions it determines to be safe, through the same mechanism as auto mode in Claude Code. A classifier compares each upcoming action, such as going to a new website or entering text, with your original request and blocks any mismatch. To keep approving actions yourself, switch the feature off in your settings.

One input to that choice is Anthropic's test of prompt injection, the hiding of malicious instructions in web content. On an evaluation using attacks sourced by professional red-teamers, Anthropic ran models with the safety classifier and with probes, which scan web content for likely attacks. No attacks succeeded against Claude Sonnet 5, Claude Opus 5 or Claude Mythos 5, while 0.3% succeeded against Claude Fable 5. Anthropic said manual checks confirmed that every successful break was in a low-severity scenario, and that mitigation work was under way.